Nothing is permitted until a rule allows it: that is the starting position of one open source runtime for AI agents. Each tool the agent attempts to use gets checked, and its access to files, network connections and data falls under rules enforced from outside the agent. Every allow or block decision goes into a log. Anthropic gives this account of NVIDIA OpenShell.